**`BetaBrowserCoordinateTarget`**

`BetaBrowserCoordinateTarget` is an object in the beta Messages API of the Claude platform that marks a point in the browser viewport. Its units are viewport pixels, the same frame as a full-viewport screenshot.

```
type: "coordinate"
x: number   (minimum: 0)
y: number   (minimum: 0)
```

The `x` value counts pixels from the left edge of the viewport, and `y` counts pixels from the top edge.